A staff engineer at a media company has watched one instructions file at the top of her monorepo grow to hold every team's habits. She wonders whether all of it should be read on every Claude Code task.

According to Anthropic's May 14, 2026 article on large codebases, Claude Code can help only as far as it can find the right context. Loading too much into each session degrades performance, and loading too little leaves Claude navigating blind. Anthropic's remedy is lean, layered CLAUDE.md files, the context files Claude reads automatically. Claude loads them additively as it moves through the codebase.

She should trim the root CLAUDE.md to pointers and critical gotchas, because Anthropic says everything else there "drifts into noise." Each team's local conventions then move into a CLAUDE.md in that team's subdirectory.